**What stays hidden when typing on a page Claude is using**

A bike shop owner, Farid, takes over a registration form that Claude opened for a parts distributor. As he types, he wonders which entries Claude can read.

In Claude Desktop's built-in browser, the panel beside the conversation, Claude is designed not to see four kinds of typed input: passwords entered in password fields, credit card information, one-time codes, and other data detected as sensitive, Social Security numbers for example.

Detection misses some things, so other sensitive details that Farid enters might reach Claude's context, meaning the information Claude has in view. One-time codes have an exception as well: when Claude itself finds a sign-in code in connected apps such as email, it does see that code. Farid should leave out of this browser anything he doesn't want Claude to see.